`BetaManagedAgentsWebFetchToolConfigParams` and `BetaManagedAgentsWebSearchToolConfigParams` are the PHP SDK classes that configure the `web_fetch` and `web_search` tools of Claude Managed Agents. Built with `enabled: false` and listed in the agent toolset's `configs` array, they switch those two tools off. The syntax below is for PHP SDK 1.0.0 or newer.

```php
use Anthropic\Beta\Agents\BetaManagedAgentsWebFetchToolConfigParams;
use Anthropic\Beta\Agents\BetaManagedAgentsWebSearchToolConfigParams;

$configs = [
    BetaManagedAgentsWebFetchToolConfigParams::with(enabled: false),
    BetaManagedAgentsWebSearchToolConfigParams::with(enabled: false),
];
```